**Q: Checking my understanding of oncall-kit: even a strong replay score tells me nothing about whether responders still question what Claude posts. True?**

True. The replay evaluation in Anthropic's On-Call Kit grades playbooks by re-running triage on resolved incidents, and `eval/replay.md` states that it does not measure whether the humans still cross-examine Claude's diagnoses. If diagnoses start being accepted without pushback, the file describes that as "a team-culture regression no replay score will catch." Its advice is to watch for the change in the threads.